Rafael is writing tests for a bot that shows his finance team when colleagues have asked for a higher Claude spending cap. His mock server never matches, because he guessed the URL from the Python attribute path and placed it below /spend_limits.

In the Anthropic Python SDK (beta), these are spend limit increase requests. The methods sit under `spend_limits`, but the HTTP path does not:

```python
increases = client.beta.organization.spend_limits.increase_requests
page = increases.list(**params)
one = increases.retrieve(spend_limit_increase_request_id)
```

`client` is the SDK client, `params` holds the request parameters, and the ID identifies one request. `list` sends GET /v1/organizations/spend_limit_increase_requests and returns `SyncPageCursor[BetaSpendLimitIncreaseRequest]`. `retrieve` sends GET /v1/organizations/spend_limit_increase_requests/{spend_limit_increase_request_id} and returns a single `BetaSpendLimitIncreaseRequest`. Rafael's mock starts matching once its routes use `spend_limit_increase_requests` directly after /v1/organizations/.